**Going back through Claude Code's history, I seem to remember that Pro subscribers had to pay extra for Opus 4.5 at first and only got it included later. Am I remembering that correctly?**

Your memory matches the changelog. Claude Code 2.0.51 added Opus 4.5 and let Pro users purchase extra usage in order to access it in Claude Code. Later, Claude Code 2.0.58 announced that Pro users had access to Opus 4.5 as part of their subscription.

Version 2.0.51 carried two related items. It updated usage limits for Claude Code users to give them room to try the new model, and it introduced Claude Code for Desktop, available at https://claude.com/download.